A platform engineer named Tomasz is moving his self-hosted sandboxes to a newer release of their sandbox software. He finds a guide about network policy baked into the image and wonders who wrote it and whether it needs updating.

The file is the `openshell-policy-advisor` skill in the anthropics/claude-quickstarts repository, under `managed-agents/self-hosted-sandboxes/openshell-policy/sandbox/openshell-skills/`. It is part of NVIDIA OpenShell's policy advisor guide, copied unmodified from OpenShell v0.1.2 under the Apache License 2.0, with the license text in `LICENSE` in that folder.

The folder's README explains why the copy exists. OpenShell's supervisor installs the guide at `/etc/openshell/skills/` itself, but under the 0.1.2 docker driver the workload runs non-root with no capabilities and cannot be written to, so the files never arrive. The sandbox image copies them there instead. The README tells Tomasz to replace them with the same files from the OpenShell release he runs.